**Primary key for storing plugin installation settings locally?**

*Modeling Claude Enterprise Plugins API data in Postgres. I also want a "changed by" column.*

Use the pair `(plugin_id, target)`. An installation setting, which controls who can use an organization-owned plugin, has no `id` and is addressed by that pair. The object looks like this:

```json
{
  "type": "plugin_installation_setting",
  "plugin_id": "plugin_01Hq3vX8kZcN2mB7pR4tY9wL",
  "target": { "type": "rbac_group", "rbac_group_id": "rbac_group_01F3xQqQzXyWvUtSrQpOnMlK" },
  "installation_preference": "available",
  "created_at": "2026-09-02T10:00:00Z",
  "updated_at": "2026-09-02T10:00:00Z"
}
```

Your "changed by" column can't be filled from this object, because no actor is recorded on the setting. The actor appears on the setting's `plugin_installation_preference_updated` activity event, so take it from there. Reading settings requires an Enterprise Admin API key with `read:plugins`.